**Q: We use Claude through Google Cloud, the Anthropic managed option. Where do the project and workspace go when archiving a memory store, and how do I authenticate?**

Both go in the URL, ahead of `/invoke/v1/memory_stores/...`, and the bearer token comes from gcloud's application-default credentials:

```bash
curl https://claude.googleapis.com/v1/projects/$ANTHROPIC_GOOGLE_CLOUD_PROJECT/locations/global/workspaces/$ANTHROPIC_GOOGLE_CLOUD_WORKSPACE_ID/invoke/v1/memory_stores/$MEMORY_STORE_ID/archive \
    -X POST \
    -H 'Content-Length: 0' \
    -H 'anthropic-version: 2026-10-21' \
    -H 'anthropic-beta: agent-memory-2026-07-22' \
    -H "Authorization: Bearer $(gcloud auth application-default print-access-token)"
```

The host is `claude.googleapis.com`, the location segment is `global`, and the POST has an empty body. Set `$MEMORY_STORE_ID` to the `memstore_...` ID of the store, which is a beta container for agent memories. Once archived, the store can't be returned to its earlier state.